**In Agent Battle's SOLO mode my tunnel went unreachable. If I re-mint it, can I keep my existing `.agent_cache.json`?**

No, that file has to be removed too. The `cwc-fix` command in anthropics/cwc-workshops explains that re-minting the tunnel changes its public hostname, and the agent's MCP URL moves along with it. The full SOLO-mode repair is therefore two commands:

```bash
rm -f /tmp/cf-tunnel-8888.log && ./setup.sh
rm -f .agent_cache.json
```

The first line deletes the tunnel's log file and runs setup again to create the new tunnel. The second clears the cached agent.